A podcast-hosting team asks a contractor to try creating an account through its Claude connector. The developer's own attempts succeed, but the contractor can't sign in.

The first place to look is the OAuth app's **Settings** tab in the Claude Console. With signing in with Claude, which is a Beta Service, the **Who can link** setting controls who can use the app. If it reads **Test users only**, the contractor's email address has to be added to the app's **Test users** list. The address to add is the one on the Claude account that the contractor uses for the test.

In this mode the team should also show its Claude sign-in button only to test users, for example by checking a cookie, and make sure the login page recognizes the contractor's browser as a tester's.